**Q: My problem opens with "N=pq". Will /math-proof:siege mistake that for one of its settings?**

It won't. The siege skill of the math-proof plugin for Claude Code accepts NAME=value settings at the start of the message, but it reads a leading token as mathematics when the left side is a single letter or not all capitals, or when the right side is not a whole number. "N=pq" fails on both sides. "n=3" has a single lowercase letter on the left, "AB=AC" has no whole number on the right, and "f(x)=…" is not an all-capitals word, so all three belong to the problem as well. MAX_ROUNDS=8 is a setting. Any "=" further inside the problem statement is also treated as mathematics.